Rounded figures are not enough for the billing engineer at a real estate listings company. Claude works in both a desktop photo catalog and a web listing form, the team keeps switching member tools on and off, and she has been adjusting "about 4,500" and "about 6,600" by hand.

Claude Platform offers two better numbers for `computer_toolset_20260801` (computer use) and `browser_toolset_20260801` (browser use). Before sending a request, she can call the token counting endpoint, which estimates the input count in advance. After the request, the `usage` object in the response reports the exact count. The approximate overheads vary by model and by which members are enabled, so the endpoint is the way to compare configurations ahead of time, and `usage` is the figure to record for billing.